# Worked Example: A Cross-Department Brief with Claude

Anthropic says that local governments, national agencies, and international institutions rely on Claude. Its reasoning is that government teams have more work than headcount allows, so Claude adds capacity by taking on document review, research, drafting, case processing, and coding. One use case that Anthropic presents is turning department data into national programs.

**The attachments.** Anthropic's sample request supplies two files:

- District_Health_Facilities_Q2_2026, a 4.2 MB XLSX file
- School_Enrollment_2026, a 23.6 MB CSV file

**The prompt.** "Using the attached district health reports and school enrollment data, identify the ten districts where cervical cancer screening rates and secondary school attendance for girls are both below the national median. Draft a brief for the Minister with the overlap, likely causes, and three joint interventions the two ministries could run together."

**How the request maps to the use case.**

1. Claude joins datasets across departments, here health reports and school enrollment.
2. It shows where health and education outcomes overlap, here the ten districts below the median on both measures.
3. It drafts a brief with interventions that the departments can run together, here three joint ones.

**Review.** Anthropic says Claude does this kind of work with reasoning that teams can review before they decide.

**National-level goals.** Health and education also appear in an unnamed testimonial on Anthropic's Claude for government page. It calls the partnership with Anthropic an important milestone in Rwanda's AI journey and sets a goal of deploying AI solutions at a national level to strengthen education, advance health outcomes, and enhance governance.